**Q: My understanding is that after a Zoom App is installed, later authorizations happen inside Zoom without bouncing the user out to a browser. True?**

True. Subsequent opens use In-Client OAuth, per the Zoom Apps architecture reference in the partner-built Zoom plugin (Anthropic's knowledge-work-plugins repository). Zoom loads your frontend, which calls `zoomSdk.config({...})` from the `@zoom/appssdk` SDK and then:

```javascript
zoomSdk.authorize({ codeChallenge, state })
```

The user approves in a Zoom popup, with no browser redirect. The `onAuthorized` event then fires with an authorization code. Your frontend sends that code to your backend, which exchanges it plus the `code_verifier` for tokens, and the app is authorized.